The workspace ID is a value that everyone who calls Claude Models on Google Cloud (Anthropic managed) needs. This offering is the Claude API, run by Anthropic and reached through a Google Cloud project. You find the workspace ID in the Claude Console. Copy it while you are there during the final step of account setup, and pass it on to your developers.